**Will the Claude API shrink my computer use screenshots if they're too big?**

*I assumed oversized images get downscaled automatically, so I'm returning raw screen captures to `computer_toolset_20260801`. Where do I declare my display size?*

You don't declare it anywhere, and nothing gets shrunk for you. The `computer_toolset_20260801` toolset, which gives Claude screenshot, mouse and keyboard control of a desktop, takes no display dimensions. Every image you send back in a `tool_result` block, whether it answers a `screenshot` call or a `zoom` call, has to be within your model's image size limits already. When an image is too large, the API rejects it with a validation error instead of downscaling it. Resize in your own application before you build the result.